Compiler errors pile up in a C# field-inspection app after a NuGet update. Each points at a line in an object initializer that states what kind of block is being built, using an enum that has vanished.

In v12 of the `Anthropic` C# package, a `required` property with one possible value had a single-member enum, such as `BetaManagedAgentsTextBlockType.Text`. In v13 (Claude API version `2026-10-21`) the property is a `JsonElement` that the constructor fills in, the way `TextBlockParam.Type` already worked. Delete the line:

```csharp
// Before
new BetaManagedAgentsTextBlock
{
    Type = BetaManagedAgentsTextBlockType.Text,
    Text = "Hello Claude!",
};

// After
new BetaManagedAgentsTextBlock { Text = "Hello Claude!" };
```

Nearly all such properties are `Type` on classes under `Anthropic.Models.Beta`: `Agents`, `DeploymentRuns`, `Deployments`, `Dreams`, `Environments`, `MemoryStores`, `Sessions`, `UserProfiles`, and `Vaults`. Optional properties keep their enum.